**Watching output live during a Ruby tool loop**

To display Claude's text and tool calls while they are being produced, rather than after a message is complete, a Ruby program needs access to the stream behind the response. The Anthropic Ruby SDK's tool runner (beta, created with `client.beta.messages.tool_runner`) hands that stream to a block through `#each_streaming`. Checking `respond_to?(:text)` limits printing to events that carry text.

```ruby
runner.each_streaming { |stream|
  stream.each { |event| print(event.text) if event.respond_to?(:text) }
  puts stream.accumulated_text
}
```